The founder of a small analytics startup handles her own selling and wants an email to a buyer she met once at a dinner. She asks Claude, which has the Common Room plugin installed, to draft it. Common Room has little on him, and a web search turns up almost nothing either.

Under the plugin's compose-outreach skill, part of a partner-built plugin in Anthropic's knowledge-work-plugins repository on GitHub, Claude is told not to draft in this situation. The drafts are meant to be built from real hooks, and there are none yet. Instead the skill directs Claude to do three things: show only what was found, say what is missing, and ask the user for prior-conversation context or a reason to reach out now. The founder can then describe what they discussed at dinner, which is the kind of prior-conversation context the skill asks for.